The `agent.yaml` files in Anthropic's `anthropics/financial-services` repository are the manifests for its Claude Managed Agent templates. They use the real `POST /v1/agents` field names, plus a few conveniences that the deploy script resolves. Two of these concern the system prompt:

```yaml
system: {file: ../../plugins/agent-plugins/<slug>/agents/<slug>.md, append: "..."}
```

resolves to `system: "<inlined contents + append>"`, the file's contents followed by the appended text, and

```yaml
system: {text: "..."}
```

resolves to `system: "<text>"`, a plain string.